**Q: I know Claude's per-token prices pretty well by now. Can I just estimate our savings from memory?**

No. Per-model prices for the Claude API should always be read from Anthropic's live Pricing page, and remembered rates are not an acceptable substitute. The `/claude-api cost-optimize` workflow requires fetching two pages before anything is sized: the Pricing page and the platform guide "Optimizing for cost and intelligence". Per-model measured figures change with each model release, which is why the fetch is a required step.

The report's opening section lists the pages fetched along with their dates. Other references, such as the cost optimization cookbook and the Usage and Cost Analytics API docs, are fetched when you need the full write-ups or schemas.